One giant prompt handles every incoming claim at the bicycle insurer where Elin is a backend developer. It classifies, summarizes and drafts a reply all at once. She suspects the job should be split up but cannot decide between fixed steps and something more autonomous.

The "Agents and workflows" section of the Claude Academy course "Building with the Claude API" (academy.claude.com) addresses that choice. After the opening lesson, Agents and workflows, it teaches Parallelization workflows, Chaining workflows, Routing workflows, Agents and tools, Environment inspection, and Workflows vs agents.

Elin can study the three workflow patterns first, then the two agent lessons, and use Workflows vs agents for the comparison she needs. The section ends with the Quiz on Agents and Workflows, which takes 5 minutes and is quiz 7 of 8 in the course. The Final Assessment comes directly after it.